**We just hooked up Enterpret to Claude. I assumed it only reads support tickets, since that's where most of our complaints land. Is that right?**

No, support tickets are just one of the channels. With Enterpret connected, you can ask Claude what customers are saying across five kinds of material: support tickets, transcripts of sales calls, app reviews, NPS and CSAT surveys (net promoter score and customer satisfaction), and Slack. Enterpret unifies all of these in what it calls your customer context graph, its combined store of your customer feedback. A question such as "What are people saying about our new billing page?" can therefore draw on call transcripts, reviews and survey comments along with tickets.